**"Deprecated" next to my Claude model: is the app already broken?**

*Total beginner here. The Claude model my side project calls is now marked Deprecated and I panicked. Did it stop working?*

It still works. A Deprecated Claude model remains functional and keeps responding to requests, but Anthropic has stopped recommending it. Two things come with that label: Anthropic assigns the model a retirement date, and it names a recommended replacement. There is a warning attached as well. Deprecated models are likely to be less reliable than active ones, so Anthropic advises moving workloads to an active model for the best support and reliability. Your real cutoff is the retirement date, because requests to a model fail once it is retired.